**`org:manage_tunnels` is replaced when moving off chart 1.x**

`org:manage_tunnels` is the federation rule scope to change when upgrading Anthropic's MCP tunnel Helm chart from 1.x to 2.0.0. The rule in question is the Workload Identity Federation rule through which the chart's setup component authenticates under programmatic access. Its new scope is `workspace:manage_tunnels`, and the edit is made in the Claude Console. MCP tunnels on Claude Platform are available as a research preview.